Two features share one recruiting app: a button that condenses a résumé using instructions the vendor wrote, and an open chat where recruiters ask Claude for anything. The vendor plans to offer employers Enterprise Frontier Safeguards (EFS) on Claude Platform and has drafted one checklist for both features.

One checklist won't do, because promptable and non-promptable offerings each have their own requirements. The chat is promptable (open-ended instructions and output), so each end customer must be eligible for EFS when first served with it. The button is non-promptable if the product enforces its limit. It can serve all its end customers, and only those who store their own safety data and review their own Safety Cases must be eligible. On a cloud platform, including Claude Platform on AWS, start with the requirements for each kind of offering. Classification also sets how many user profiles the vendor needs.